# Code Review: Handler-Based App Tool in an MCP App (TypeScript)

**Context.** This change registers `add_item` as an app tool, so Claude can add entries to a shopping list in an open view (a rendered instance of the MCP App's UI in Claude). It uses the MCP Apps SDK handlers with hand-written JSON Schema. The submitted excerpt:

```ts
const app = new App({ name: "Shopping list", version: "1.0.0" });

app.oncalltool = async ({ name, arguments: args }) => {
  const item = document.createElement("li");
  item.textContent = args.name;
  document.querySelector("#items")?.append(item);
  return { content: [{ type: "text", text: "Added " + args.name + "." }] };
};
```

**Comment 1: constructor.** The handler route calls for a second argument:

```ts
const app = new App(
  { name: "Shopping list", version: "1.0.0" },
  { tools: { listChanged: true } }
);
```

**Comment 2: no definitions.** Nothing here describes the tool. Set `onlisttools` to return an object whose `tools` array holds the definitions:

```ts
app.onlisttools = async () => ({
  tools: [
    {
      name: "add_item",
      title: "Add item",
      description: "Add an item to the shopping list that is open in this view.",
      inputSchema: {
        type: "object",
        properties: { name: { type: "string", description: "The item to add" } },
        required: ["name"]
      }
    }
  ]
});
```

**Comment 3: unchecked input.** The handlers don't validate arguments, so `oncalltool` must verify both the tool name and the argument type before it touches the list. Put this guard first, and have it explain the correct call:

```ts
if (name !== "add_item" || typeof args?.name !== "string") {
  return {
    content: [
      { type: "text", text: "Nothing was added. Call add_item with the item's name as a string." }
    ]
  };
}
```

The remaining lines, which append the item and return the "Added" text, are fine as written. Note for testing: app tools aren't available in every organization or conversation.